**Q: Reviewers on anthropic-sdk-rust keep saying "match the other SDKs". Beyond option names and defaults, what does that include?**

A: The CLAUDE.md of Anthropic's Rust SDK says that matching the other Claude SDKs also covers header semantics, model-visible strings and helper shapes. Its example of a helper shape is the accumulated stream, which returns the non-streaming `Message`. Client-side policies are covered too, on the condition that the SDK has them. The example given for such a policy is the non-streaming `max_tokens`/timeout guard. A change that touches any of these areas is expected to behave the way the other Claude SDKs do.